Archiving a session and deleting one are separate permissions on Claude Platform on AWS. A call to `POST /v1/sessions/{id}/archive` is authorized by the IAM action `ArchiveSession`, whereas `DELETE /v1/sessions/{id}` is authorized by `DeleteSession`. Starting a new session through `POST /v1/sessions` depends on `CreateSession`, and enumerating sessions through `GET /v1/sessions` depends on `ListSessions`. Reading an existing session and writing to it complete the group, under `GetSession` and `UpdateSession` respectively.